**What does a passing test of connector sign-up look like?**

*I added my test server as a custom connector and appended `&idp_hint=claude` to the authorization URL. Which screens should I see if sign-up with Claude works?*

After you sign in with your test Claude account, expect this order in the beta flow: Claude's approval page comes first, then your sign-up steps if you have any, and then your permission screen, where the person allows Claude to access their account. Allowing access should return you to Claude with the connector connected. Along the way, confirm that your privacy policy and terms were shown before the account was created. When the test is finished, remove the custom connector from Claude.